Tier inversion, in Claude cost work, is the case where a model one tier higher costs less per run than the tier below it. Since this can happen, the ordering of tiers says little that is dependable about the ordering of costs. The working rule applies to steady-state tuning, where an app already uses a current-generation Claude model with a tuned prompt and is only being trimmed: sweep effort downward from the present setting, and always add one eval probe of the next tier up at low effort.